Syncing groups from an identity provider through SCIM and creating groups by hand are the two ways to get groups into Claude Enterprise organization settings. Either route should be finished first by an organization that wants to give certain groups access to Anthropic's human support team, because those groups need to exist before Support contacts is configured.